A connection to seopop.io and a skill for questions about a website's SEO or AI search presence come together in one Claude marketplace plugin. The connector that reaches seopop.io carries the name Seo Pop, while the skill is called `seo-pop`. These two components make up the included contents of the plugin, which shares the connector's name: Seo Pop.